**Listing and reading an agent's memory files**

To see what has been saved, Claude needs a directory listing, and to read a note it needs the file's text. One command in the Claude Cookbook's sample Python handler serves both needs. Given a folder, it returns the names inside or says the folder is empty; given a file, it returns each line prefixed with its number. When the tool input has no `path`, the handler falls back to `/memories`:

```python
if cmd == "view":
    return self._view(tool_input.get("path", "/memories"))
```

That command is `view`, one of six in the Claude API's `memory_20250818` tool.